**Duplicate accounts after directory sync**

A second Claude for Government account can appear for one person when the directory pushes a new entry under an address other than their sign-in address and a provisioning rule (a group-based routing rule) places that entry. The account the person really uses is then out of reach of a directory deactivation. Tenant administrators prevent this in the identity provider, by having it send each person's sign-in address as the primary SCIM email.